**"But we're on AWS": a conversation about Managed Agents memory stores**

Priya had been asked to give a support agent a memory store, the beta Claude Managed Agents feature that keeps information across sessions. She asked Marco which beta header to use on AWS.

"Which one do you mean?" Marco said. "Amazon Bedrock and Claude Platform on AWS are two separate platforms, and their memory store rules differ."

"I assumed those were two names for one thing."

"They aren't. On Claude Platform on AWS, memory store calls carry `agent-memory-2026-07-22`. On Amazon Bedrock they carry `managed-agents-2026-04-01`. Of the four platforms that support stores, Bedrock is the only one that uses that header for store requests. The Claude API and Claude Models on Google Cloud (Anthropic managed) use `agent-memory-2026-07-22`."

Priya checked the account. The agent ran on Claude Platform on AWS, in a self-hosted environment.

"Then the header isn't your main obstacle," Marco said. "On Claude Platform on AWS, a session on a self-hosted environment can't attach a memory store. Claude Models on Google Cloud (Anthropic managed) won't help either, since stores aren't supported there for sessions on self-hosted environments."

"And if we looked at Bedrock?"

"Expect a different access model. The agent reaches the store through memory tools that the service runs, with no directory mounted in the sandbox. For the setup you follow AWS's documentation, and you don't send `agent-memory-2026-07-22` there."